After months of watching swing videos on his phone, an electrician still plays about the same on weekends. He is deciding whether to keep collecting free advice or to see an instructor.

The listing for PGA – Play Golf, an app in the Claude marketplace, takes a position on that choice. It says: "Online tips and videos can help, but taking a lesson with the right coach is the most effective way to make lasting improvements and play better golf with confidence." This is the listing's own claim, and it grants that videos have some value while ranking a lesson above them. The claim also depends on having the right coach. If the electrician is persuaded, the app lets him find a coach matched to his goals, skill level, location and schedule, and then book a lesson.